**Briefing: the Outtake webinar on long-running agents**

**What it is.** "Long Running Agents: How Outtake built a cyber investigator on Claude" is an on-demand webinar hosted on claude.com. Two of its featured speakers come from Outtake (Alex Dhillon and Jack Hayford) and two come from Anthropic (Jacob Richards and Justin Young).

**What is demonstrated.** Outtake walks through its Recon Agent in a live demo. The Recon Agent is the cyber investigator named in the title, and Claude is what it is built on. According to the webinar's description, the agent takes one threat indicator and follows it to the entire adversarial network behind it, and it does this in minutes.

**What is taught.** The webinar lists three learning topics:

1. The first is how Outtake uses Claude to investigate and map threat infrastructure autonomously and at scale.
2. The second is a set of practical patterns for building long-running agents, the kind that handle complex, multi-step workflows.
3. The third is the lessons learned from shipping agentic security workflows in production.

**Who it addresses.** The practical takeaways are meant for two groups. One group is builders who create long-running agents. The other is defenders who are reimagining their security workflows.